**Q: Our Codacy results are full of findings that have nothing to do with our stack, and honestly the team has stopped reading them. Is there anything in the Codacy plugin for Claude Code that fits the configuration to the project?**

The configure-codacy skill is built for this job. As the Codacy plugin's marketplace listing describes it, the skill tailors Codacy configuration to a project by discovering the project's stack, enabling the right tools and patterns, and running analysis. It also works to reduce noise, for example by disabling patterns that are irrelevant or noisy. That last part addresses your complaint, since findings unrelated to your stack point to patterns that are irrelevant to the project.